Rhizome AI's Claude Marketplace listing describes what Enterprise accounts of the plugin can search for South Korea, Brazil and Taiwan. The South Korea MFDS data covers reviews, drug/biologic/device regulations, guidance, notifications and clinical trials. The Brazil ANVISA data covers guidance, legislation, clinical research guidance and CONEP resolutions. The Taiwan TFDA/CDE data covers guidance, announcements, drug safety communications, regulatory notices and drug/device laws.